**Q: My app runs on asyncio. Must I wrap the Claude Python client in a thread, or is there something I can await?**

You can await it directly. The Anthropic Python SDK includes an asynchronous client, `AsyncAnthropic`. Import it in place of the synchronous `Anthropic` class and put `await` before `client.messages.create`:

```python
import asyncio
from anthropic import AsyncAnthropic

client = AsyncAnthropic()


async def main() -> None:
    message = await client.messages.create(
        max_tokens=1024,
        messages=[{"role": "user", "content": "Hello, Claude"}],
        model="claude-opus-5-6",
    )
    print(message.content)


asyncio.run(main())
```

The call sits inside an `async def main()` function, and `asyncio.run(main())` starts it. This example passes the same `max_tokens`, `messages` and `model` arguments that a synchronous call takes.